A chief technology officer at a media group has a list of needs from his company's Model Context Protocol (MCP) deployment. Some concern permissions, some concern security, and some concern the gateway in front of the servers. He does not want to raise each item separately as a lone voice in several community groups.

The MCP Enterprise Interest Group (IG) serves as a channel for such lists. One of its in-scope activities is providing structured input from enterprise practitioners on enterprise-specific requirements to the Authorization IG, the Security IG, the Gateways IG, and other groups.

He can bring the list to the Enterprise IG as deployment experience and requirements. The group shapes gaps like these into problem statements and structured recommendations and passes them to the groups that work on each area.